An insurance claims summarizer has three routes: live calls to the Claude API, a bulk job sent as batches, and a deployment on Microsoft Foundry. Its architect wants refusals handled the same way on all three.

Server-side fallback, the beta (`server-side-fallback-2026-07-01`) whose `fallbacks` parameter makes the API retry a refused request on another model, covers only the first route. The other two answer with a 400 `invalid_request_error`:

```text
requests[{index}] (custom_id='{custom_id}'): The `fallbacks` parameter is not supported for batch requests.
```

```text
The `fallbacks` parameter is not supported for Azure AI Foundry requests.
```

The second message means Microsoft Foundry, under a different name. On both routes, refusals have to be retried without `fallbacks`. For batches, the architect removes the field, since one request that sets it gets the entire batch rejected, and retries refused requests separately. On Microsoft Foundry, the choices are client-side fallback or a retry of the team's own.